How do you keep a health endpoint working without a login on a host that also serves a tunneled Model Context Protocol (MCP) server? In Claude Enterprise, sharing the server's port would expose it, because an MCP tunnel route opens up all paths on the internal host and port that it forwards to. Metrics endpoints and MCP servers lacking sign-in raise the same problem. All of them belong on a separate port that no tunnel route uses.